**Tasks whose next step depends on the last discovery**

Literature reviews, investigative journalism, competitive analysis and technical troubleshooting have something in common. The answer lies outside the question, and the best sequence of steps becomes clear only while investigating. Whether to look up company financials or regulatory filings, for instance, depends on what turns up about the business model. Work of this shape is a strong fit for a research agent built with the Claude Agent SDK.